When deciding where to generate tokens for a Zoom Cobrowse integration, and how many to generate, the advised answer is to create them on the server and to issue a distinct JSON Web Token (JWT) per role. The customer session, `role_type=1`, gets one JWT, and the agent session, `role_type=2`, gets another. That advice comes from the "Two Roles Pattern" guide in the cobrowse-sdk skill of the Zoom plugin, found in Anthropic's knowledge-work-plugins repository.